A custom expiry period can revert to 2,555 days, about 7 years, after a Terraform apply on the Amazon S3 setup for Enterprise Frontier Safeguards (EFS, in beta) customer-owned storage. The cause is an apply that omits the value, which restores the default for Safety Case files and team responses. To keep your own number of days, include `review_expiry_days` each time you apply.